**`dyld` errors while installing Claude Code on macOS**

`dyld: Symbol not found`, `dyld: cannot load`, and `Abort trap: 6` during a Claude Code installation all indicate that the binary is incompatible with the Mac's macOS version or hardware. Two forms point specifically to a macOS version that is too old. The first is a missing symbol that references `libicucore`:

```text
dyld: Symbol not found: _ubrk_clone
  Referenced from: claude-darwin-x64 (which was built for Mac OS X 13.0)
  Expected in: /usr/lib/libicucore.A.dylib
```

The second is the loader rejecting one of the binary's load commands, for example `load command 0x80000034 is unknown`.